**`the parser stopped` and `the engine ran out of stack loading the file`**

After a mod's name, `hooks module did not load:` and a file name, Claude Code can give one of these reasons:

```
code nested too deep to scan (the parser stopped: <message>)
the engine ran out of stack loading the file (code nested too deep): <message>
```

Either means code in that one file of the hooks module is nested so deeply that Claude Code ran out of stack reading it. Neither gives a line number or says what kind of code is nested, so find the deepest part yourself and rewrite it to nest less. For an installed mod you didn't write, ask its author.